A nightly test at a furniture retailer lists what the assembly-help agent has saved under one folder of paths and compares it with an expected list. The team is about to change the beta header on these calls and wonders whether the test will break.

The saved notes are memories, path-addressed text documents in a memory store, a beta Claude Managed Agents feature. The listing endpoint is:

```
GET /v1/memory_stores/{memory_store_id}/memories
```

It behaves the same under `managed-agents-2026-04-01` and under `agent-memory-2026-07-22`. Results come back in a stable, server-defined order, and the `path_prefix` and `depth` parameters apply the same way with either header, so the switch alone doesn't alter the listing. The change must be a swap, though: sending both headers on one memory store request returns a `400` error. On Amazon Bedrock, only `managed-agents-2026-04-01` should be sent.